The Code with Claude session on memory and dreaming deals with two parts of Claude Managed Agents. Its central framing is that memory and dreaming are what turn Claude Managed Agents into self-learning systems. The session walks through design considerations for memory architectures, and it also covers how dreaming verifies and enriches memory between sessions.